**General fixes for Claude for Android app integrations**

Claude for Android works with device apps for messaging, email, calendar, alarms, timers, location and maps, plus Health Connect (in beta on Pro, Max, and Ultra plans only). For issues with any of these features, two general fixes apply: restart Claude for Android, or update the app to the latest version from the Google Play Store.